`event.id` in a Claude Managed Agents session is assigned by the server. An optimistic message, meaning one the client renders locally before the server acknowledges it, has to be matched to that ID, and how to do so is application-specific. The typical approaches use the return value of `events.send()` or rely on FIFO (first in, first out) ordering.